A Mac developer wants to study an agent that controls a real macOS desktop, and he is about to launch a sample on the laptop he works on every day.

He should set up a virtual machine first. The sample is Computer Use Best Practices, a project in Claude Quickstarts (GitHub repository anthropics/claude-quickstarts). It is a pedagogical reference implementation of a computer-use agent, meaning one built for teaching, and it is native to macOS. The Computer Use Demo in the same repository is containerized, but this project is different: it runs directly against the macOS desktop. For that reason the README attaches the warning "run it in a VM!" to its description.